**Q: How do I figure out whether an AI model "knows" my subject well enough to trust it?**

Change the question a little. Claude Academy's AI Capabilities and Limitations course says the practical question isn't "does the AI know this?" but "how well-represented was this in what it read?" A model's knowledge comes entirely from training data, and coverage in that data is uneven. Topics that showed up frequently, recently within training, and consistently are where the model is well-stocked. Rare, niche, local, or contested topics, and anything after the knowledge cutoff (the date its training knowledge is frozen), are where it is thin. Estimate which description fits your subject before you rely on the answer.